**Q: Terminology check, please. "Eligible for ZDR" on Claude thinking: what exactly does that cover, and is there fine print?**

ZDR stands for zero data retention. Thinking, the feature that lets Claude reason through a problem before it answers, has the status Eligible for it. The applicable endpoint is the Messages API's `/v1/messages`, on requests that include `thinking`. An organization that operates under zero data retention can therefore use thinking in those calls.

There is one condition attached: restrictions apply to Covered Models. The eligibility isn't unconditional for every model, so find out whether the model named in your request is a Covered Model and which restrictions it carries before relying on the ZDR status.